An IP allowlist entry for a home or mobile address is fragile. The allowlist (beta) lets a Claude Platform or Claude Enterprise organization accept covered requests only from listed IP ranges, and each request's public address is compared with the list. Home and mobile addresses can often change without notice. After such a change the old entry no longer matches, and the person who relied on it is locked out.